Fundamental Research Labs is a research lab focused on building more human-like AI. Anthropic's customer case study of the company described it as two years old. Its first commercial product is Shortcut, an AI-powered spreadsheet tool. Shortcut works across Excel and Google Sheets, and it is also available as a standalone web and desktop app.